The GLib main loop is the event loop through which the Zoom Meeting SDK for Linux executes its callbacks. A bot includes `<glib.h>`, creates the loop with `g_main_loop_new(NULL, FALSE)`, and starts it with `g_main_loop_run(loop)`, a call that blocks until the loop quits. Periodic tasks are added with `g_timeout_add_seconds`. The Zoom plugin's `meeting-sdk/linux` skill warns that a bot with no GLib loop never receives its callbacks and that its join hangs indefinitely.

```cpp
#include <glib.h>

// Setup main loop
GMainLoop* loop = g_main_loop_new(NULL, FALSE);

// Add timeout for periodic tasks
g_timeout_add_seconds(10, check_meeting_status, NULL);

// Run loop (blocks until quit)
g_main_loop_run(loop);
```